**Q: Help! I added a big index of links to our internal docs in one of the files that `REVIEW.md` includes, and now the check run says our instructions weren't applied. Why would links break everything?**

You probably went past the link limit. Claude Code's Code Review allows 64 or fewer Markdown links in total across the root `REVIEW.md` and the files it includes with `@` lines. Beyond 64, the review drops the whole root `REVIEW.md`, not just the included files, and the check run says that the instructions weren't applied.

Some links are exempt from the count: those to `http`, `https`, or `mailto` addresses, those to `#` anchors, and any link inside an included skill file (`SKILL.md`). Remove enough of the other links, such as those to repository files, to reach 64.